**Handoff question: what do I send our admin so they can hook up an MCP server from our Claude Enterprise tunnel, and what will they click?**

Send an Owner (or Primary Owner) the connector URL, the authentication settings to choose, and the OAuth client ID if there is one. In claude.ai, the Owner then does this:

1. Open **Organization settings > Connectors**, click **Add** or **Add connector**, and select the custom connector option. If asked for a type, pick **Web**.
2. Enter the URL, check or enter the name, and choose the authentication settings.
3. Leave **Tunnel OAuth configuration** off and click **Add**.

That is the standard flow. If the OAuth authorization server is inside your network or its source-IP allowlist blocks Anthropic, check first whether it has a tunnel route and split metadata, because some of those cases replace these steps.